A 404 from the Compliance API's Security posture endpoint can consume rate-limit quota. It counts against both the parent organization's shared limit and the endpoint's own lower limit in three cases: Security posture isn't available to the requested organization, the Security posture page has been turned off for that organization, or the endpoint doesn't serve that organization.